Yuki wrote her own system prompt for a customer-support agent. A colleague's coding agent got cache reuse across machines by switching on one setting, so she copied that setting into her project, and nothing changed.

The setting is the Claude Agent SDK's `excludeDynamicSections` (`exclude_dynamic_sections` in Python). It belongs only on the preset object form of the system prompt, the one that selects `claude_code`, the Claude Code CLI's prompt:

```typescript
const systemPrompt = {
  type: "preset",
  preset: "claude_code",
  excludeDynamicSections: true
};
```

When a custom prompt is passed instead of the preset, the SDK ignores the option. It also requires TypeScript SDK v0.2.98 or Python SDK v0.1.58 or later.

To keep a custom prompt's instructions cached, the TypeScript SDK offers a different mechanism: an array of strings with the `SYSTEM_PROMPT_DYNAMIC_BOUNDARY` marker between the static part and the per-request part. That array form isn't available in Python.